Codename goose, Block's open source AI agent, sits in what Bradley Axen called "a complete workflow loop." Axen, Block's Principal Data and Machine Learning Engineer, described it in Anthropic's case study: "We run the LLM through a Databricks endpoint, connect it to our agent system goose, and then goose can call back to Databricks to access our databases and datasets." The LLM, or large language model, is Claude by default in Block's internal deployment.